# Decision guide: propose, flag or leave alone in a crm-autopilot deal cleanup

Anthropic's Small Business plugin includes the crm-autopilot skill, whose worked cleanup example audits a fictional HubSpot deal, "Acme Q2 Expansion." The example takes every field check from the skill's `cleanup-checklist.md` file and applies it to that one deal. The checks come to seven items: last activity date, next-step field, deal stage, close date, amount, associated contacts, and notes hygiene. Five of them show how the evidence in the scenario decides the outcome.

| Check | Question asked | Finding in the scenario | Outcome |
|---|---|---|---|
| Next-step field | Does recent email show the listed step is already done? | The step read "send pricing," but pricing had been sent and confirmed | Propose an update |
| Close date | Does the customer's email give a later expected signing time? | The deal said May 15; the email said "should be mid-June" | Propose an update |
| Amount | Does the email's seat count times price match? | 50 seats at USD 360 = USD 18K, the same as the deal | No action |
| Deal stage | Is there evidence of stage movement? | None | Flag only — no change |
| Notes hygiene | Are there conflicting notes from the last 90 days? | None found | No action |

The deal stage gets its own treatment. It stood at "Proposal Sent," and the customer, Sarah Lin, had written that her company would sign once its legal review wrapped. Since signing was still waiting on that review, the skill reported the stage as consistent with reality and held it as flag-only, without proposing a change.

The other two checks, last activity date and associated contacts, both ended in proposals.